**What happens to data stored before your key was active**

After a year of running a screenplay feedback tool on Claude Platform, a developer adds his own encryption key. His project tracker has a task called "wait for old files to migrate to the new key," and he wonders how long it will take.

No such migration happens. With customer-managed encryption keys (CMEK), a key in your key management service wraps the data keys that encrypt what Anthropic stores, but it protects only data written after the key takes effect. Existing data, meaning prior chats, files, and sessions, stays under Anthropic's key and is not re-encrypted.

He can close the task and record the real boundary: scripts stored before the key took effect remain encrypted under Anthropic's key, and later writes fall under his. On Claude Platform, a key attached to a workspace before its first request takes effect with that request.